`thinking_delta` is the delta type that delivers thinking titles, the beta status lines in a streamed Claude Messages API response with `thinking.display` set to `"titles"`. Every title comes in a delta of its own and ends in a newline:

```sse
event: content_block_delta
data: {"type":"content_block_delta","index":0,"delta":{"type":"thinking_delta","thinking":"Outlining the provisioning and replication setup step.\n"}}
```

The interface should display the most recent title. Some events have a `thinking` value of `""`, and those should be skipped.